**Why a piecemeal migration goes wrong**

Sending the new type first and planning to add the other settings later is a mistake when moving a Claude Managed Agents (beta) agent from `coordinator` to `multiagent_20261001`. Nothing from the previous `multiagent` block is merged in, and each omitted member falls back to its default: `subagents.inline_agents`, which lets the agent define its own delegates, would be on. Put every member into a single `agents.update()`. Already existing sessions continue under the old block, so the new one shows up only in sessions created afterward.